# Decision guide: changing models in Claude Code on an Enterprise seat

A Claude Enterprise seat provides a pool of usage that is included in the organization's plan and resets on a rolling window. Opus uses meaningfully more of that quota than Sonnet, so model choice affects how long the pool lasts. Exact model names and versions change over time; the `/model` command displays what your account can use and lets you switch.

| Your situation | What to do |
| --- | --- |
| You are unsure which models are available | Run `/model`. |
| A big change needs careful thought followed by routine edits | Run `/model opusplan`. |
| A limit message has appeared | Note the reset time it gives, and meanwhile pick a lighter model with `/model`. |
| You want to use an API key until the reset | Do so temporarily, and only if your organization allows it. |

**Why split planning from execution?** `/model opusplan` assigns planning to Opus and execution to Sonnet. Opus's deeper reasoning pays off most in writing the plan. After a sound plan exists, the remaining work is largely mechanical, and Sonnet completes it for a fraction of what Opus would cost.

**Will a switch lose my work?** No. Changing models does not clear the conversation. When a session passes from Opus to Sonnet, everything Opus produced is still visible to Sonnet.

**What changes with an API key?** Usage becomes pay-as-you-go, billed per token to the Console or cloud account, so `/cost` is the command for following the session's running spend.